After the owner of an `updating-crm-records` Skill rewrites one of its scripts, production agents should not receive the result until two things have happened: reviewers have carried out a full security review, and the team has run the entire evaluation suite against the new version. Enterprise practice for Agent Skills sums this up by handling every update as a new deployment, and the evaluation run comes before promotion to production.